**Does the `apps-plugin-sdk` skill in ONLYOFFICE Developer Tools only scaffold brand-new plugins? I've inherited an old DocSpace plugin and assumed it wouldn't help.**

Its scope is wider than scaffolding. In the ONLYOFFICE Developer Tools plugin for Claude, `apps-plugin-sdk` builds, audits and explains plugins for ONLYOFFICE Apps that are made with the Plugins SDK. ONLYOFFICE Apps is the current name of DocSpace, so if your inherited plugin was made with the Plugins SDK, it falls within that scope. The skill's description says to use it whenever someone wants to create, scaffold, extend or change such a plugin. For existing code, that means you can ask for an explanation, an audit, an extension or a modification.